**Q: I remember the Anthropic C# SDK gaining full management of Admin API keys in December 2026, delete included. My cleanup script can still delete them on the latest version, right?**

No, deletion was taken out a week after it arrived. Version 13.21.0 of the Anthropic C# SDK (2026-12-14) added reading, updating and deleting Admin API keys, and version 13.24.0 (2026-12-21) then removed the endpoint that deletes them. A script that depends on that endpoint needs to change when it moves to 13.24.0 or later.

The 13.24.0 removal named only the delete endpoint. The other additions in 13.21.0 were reading and updating Admin API keys, listing Admin API keys, a `key_type` field, and filtering the API key list by type and principal.